Pickup notices from a bike repair shop go out as text messages with a hard character cap. The developer states the cap in the prompt, but Claude Opus 5.6 sometimes runs a little past it, and his truncation code chops off the shop's closing time.

Claude Opus 5.6 can go slightly over a word or character limit. Only if the limit is strict, as it is here, add this to the system prompt:

```text
When you're given a maximum word or character count, by the user or in these instructions, aim for about 70% of it, because your replies come out longer than you estimate. When you edit the user's own text or write a piece for a form or application, stay just under the limit instead. A limit given with one request covers only that reply, and one set for the whole conversation holds for later replies until the user asks for something longer. Go over a limit rather than leave out safety information.
```

In Anthropic's testing, nearly all replies then stayed within the limit, and most landed about 20 percent under it. The model can still exceed the limit to include safety information, so a length check before sending remains useful.